**Ultrareview: local or remote? And what login does it need?**

Remote. Ultrareview is a code review that you launch yourself from Claude Code, and the work happens in a cloud sandbox. To use it, you must be signed in with a claude.ai account. That sets it apart from two neighboring options. The `/code-review` command is also started by you, but it runs within your Claude Code session and is open to anyone on any plan. Code Review, the Team and Enterprise feature for GitHub, is started by pull request activity or an `@claude review` comment and runs on Anthropic infrastructure.